Lena writes training material for a data analytics team and is updating screenshots of Claude Code. She wants to teach people to tell at a glance whether a pop-up is reporting a failure, a caution or a success, and how a switched-on option reads.

Claude Code 2.1.326 gave her a short key to teach. In many dialogs, errors now start with ✘, warnings with ⚠ and confirmations with ✔. Her material should say "many dialogs" and not promise the marks in every one. The same release made loading lines, status rows, counts and durations look and read more alike. For settings that are simply switched on or off, the values now read `on` / `off` in three places: `/config`, `/memory` and auto mode setup.